Docket cost, pleading cost and outcome prediction each have their own tool in Bloomberg Law, a Claude marketplace plugin for court docket research and case monitoring. The cost of a docket corresponds to `BLAW__docket_get_docket_cost` and the cost of a pleading to `BLAW__docket_get_pleading_cost`. For outcome prediction, the tool name is `BLAW__docket_get_outcome_prediction`. Each of the three names begins with `BLAW__docket_get_`.